**Q: How do I get the actual content of an eligibility list? Anthropic TypeScript SDK, beta API.**

Call `download` on the beta eligibility lists resource and pass the list's ID first:

```ts
const response = await client.beta.userProfiles.eligibilityLists.download(eligibilityListID, { ...params });
```

The SDK sends GET /v1/user_profiles/eligibility_lists/{eligibility_list_id}/content. The return type is `Response`, which differs from the sibling method `client.beta.userProfiles.eligibilityLists.retrieve(eligibilityListID, { ...params })`: that one requests the same path without the `/content` suffix and gives back a `BetaEligibilityList`. Use `download` when the content is what you want, and type the result as a `Response` in your code.